**What should my test assert after clearing a ZDR eligibility mark?**

*Claude API, Python SDK. I send `None` for `efs_edc_20261119` on an end customer's user profile. Do I then expect the key back with a null value?*

Expect the key to be gone. Once you set `efs_edc_20261119` to `null`, the update response no longer shows it in `policy_attestations`, and that absence confirms the zero data retention (ZDR) mark was removed.

```python
client = anthropic.Anthropic()

profile = client.beta.user_profiles.update(
    "uprof_011CZkZCu8hGbp5mYRQgUmz9",
    policy_attestations={"efs_edc_20261119": None},
    betas=["platform-efs-attestation-2026-11-05"],
)

print(profile.policy_attestations)
```

The missing key tells you about the mark only. It doesn't show that ZDR traffic has stopped, since you have to stop sending that end customer's requests with ZDR yourself before making this beta call.